**Why does my `pause_turn` continuation return a 400 with Resumable Messages on?**

*Our Claude agent has always continued paused turns by resending the assistant content. Since we enabled Resumable Messages, that can fail with a 400. What changed?*

The continuation method depends on whether the request enables Resumable Messages, a beta feature of the Messages API in which one turn can span several requests. With it enabled, you continue a `pause_turn` response, which signals that a server-tool loop reached its iteration limit, by using the response's resumption token. A continuation request that enables Resumable Messages but carries no token can return a 400 error.

Appending the paused content as an assistant message and resending is the procedure for requests without the feature. With the beta on, follow the Resumable Messages steps for server tools.